Greeting-card verses at a stationery startup all start with a line that the developer writes on Claude's behalf. On `claude-opus-5-6` the request fails with a 400 error, and trying a different API version header changes nothing.

That trick is a prefill: developer-written text in an `assistant` message placed last in `messages`. In the Claude Messages API, acceptance depends on the model and not on the API version. Only Claude 4.5 and earlier models that aren't retired accept one. Every other model, `claude-opus-5-6` included, returns a 400 error.

Position is what defines a prefill. A hand-written `assistant` message earlier in the list doesn't count, so this Python list is free of one:

```python
messages = [
    {"role": "user", "content": "A birthday verse, please."},
    {"role": "assistant", "content": "Another year, another candle."},
    {"role": "user", "content": "Now one for a retirement."},
]
```

The developer ends `messages` with a `user` message and describes the desired format in the system prompt.